Whether a gene is being upregulated or downregulated can be read from the ratio between two kinds of its RNA: newly transcribed molecules that contain introns (unspliced RNA) and mature mRNA with introns removed (spliced RNA). Modeling both kinds makes it possible to estimate the future state of cells. That technique is called RNA velocity, and the scvi-tools skill in Anthropic's bio-research plugin covers it in the reference file `rna_velocity_velovi.md`.